**Was Claude only an engineering tool at Satispay?**

No, it spread well past engineering. Anthropic's case study says Claude Cowork spread organically across several of Satispay's business units. Once Claude skills became visible internally, requests arrived at a rate of roughly 20 a day from finance, legal, marketing and operations. One came from the CFO, who asked for access to financial analysis skills he had spotted himself. The expansion surprised even Chief Technology Officer Fabio Rapposelli, who said, "People across the company knew they had AI-shaped problems. When the tool showed up, they didn't need permission to solve them."